"Assume, in writing" is the route that the proposal-builder skill in Anthropic's Small Business plugin gives Claude for a discovery gap (missing job information that would change the price) when the job needs to move. The assumption goes in the proposal itself, in the text the customer sees. The skill's sample wording is:

```
This quote assumes roof access by existing ladder. If a crane or lift is
required, add USD 1,800.
```